A telemetry destination is what you add when setting up OpenTelemetry API tracing on Claude Platform. There are two ways to add one: through the Admin API, which is the platform's organization management API, or in the Console. Setting up API tracing also includes workspace selection, so the destination is not the only thing to decide.